Every function in Dmitri's logistics dashboard that talks to Claude ends with hand-written cleanup code, and a reviewer has just found a path where an early return skips it. He would like the conversation object to shut itself down without a reminder.

In the Claude Agent SDK V2 Session API (the TypeScript functions prefixed `unstable_v2_`), a session created with `unstable_v2_createSession()` closes automatically when it is declared with `await using`:

```typescript
await using session = unstable_v2_createSession({ model: 'sonnet' });
await session.send('Hello!');
for await (const msg of session.stream()) { /* ... */ }
```

The automatic close is tied to the `await using` declaration on the first line, so Dmitri writes `await using session = ...` wherever he creates a session. The rest of the code stays the same: `send()` delivers the input and `stream()` yields the messages.